Running Chromium from a sandboxed command on Linux depends on the ability to create user namespaces. A new setting in the Claude Code CLI grants sandboxed commands that ability, and Anthropic announced it in the Claude Code changelog as the change that lets Chromium run inside the sandbox. Anthropic cautions that the sandbox's restrictions should not be relied on while it is enabled. The setting is named `sandbox.allowNestedUserNamespaces`.